Share skills with groups is a role capability in Claude that matters for organizations using custom roles. In such an organization, a user's role must have this capability enabled for the option to share a skill to appear. Skills extend Claude with specialized knowledge and workflows. The capability is required in addition to an organization-level sharing toggle, which an owner enables in Organization settings > Skills. A user who doesn't see the option to share should check with the organization owner.